# Who decides what in the MCP project

Governance in the Model Context Protocol (MCP) project follows one principle: a matter is decided at the lowest level that owns it, and the decision is recorded in writing.

Three tiers apply this principle. Day-to-day decisions belong to Maintainers (stewards of a named area such as an SDK), WG Leads (who lead working groups) and IG Facilitators (who facilitate interest groups), each within their own scope. Core Maintainers, the project-wide technical leadership, step in on escalation, on cross-cutting questions, and where a process calls for them, as with specification changes and Maintainer approval. Lead Maintainers act only on contested governance decisions or when Core Maintainers cannot reach a decision.

Escalation is reserved for three cases: the contributor is blocked, the decision affects the whole project, or a documented process requires it. The path depends on the kind of disagreement.

| Disagreement | First | Second | Response time |
| - | - | - | - |
| Technical, in a pull request | Maintainer in scope | Core Maintainer | 5 business days |
| Technical, in a working group | WG Lead | Core Maintainer | 5 business days |
| Technical, in an interest group | IG Facilitator | Core Maintainer | 5 business days |
| With a WG Lead or IG Facilitator | Core Maintainer | Lead Maintainer | 7 business days |
| With a Maintainer decision | Core Maintainer | Lead Maintainer | 7 business days |
| Among Core Maintainers | Lead Maintainer | None | 10 business days |

An escalation begins as a written record of the decision, the options considered and the points of disagreement. The contributor presents it with a clear ask, and the escalation authority responds with binding guidance, a request for more information, or a further escalation.